**Customer use** is the setting for the second of two organizations that a platform uses on Claude Platform to keep protected health information (PHI) out of Enterprise Frontier Safeguards (EFS). This second organization carries customer traffic without PHI and is separate from your internal organization. The current organization goes on carrying the traffic with PHI, and it doesn't get EFS.